**Keeping a settings restriction when a session leaves the foreground**

A background session that loads all settings sources, despite a limit you set at launch, matches Claude Code's behavior before v2.1.281. On those versions, backgrounding a conversation via `/bg` or `←`, or dispatching a task from agent view (research preview), produced a session without the limit. Claude Code v2.1.281 changed this so the spawned sessions inherited the restriction you had specified with the `--setting-sources` flag.